**An old blog post of mine says 1M tokens holds 750k words for Claude. A reader claims it's outdated. Who's right?**

You both are, for different models. The tokenizer, which splits text into tokens, changed with Claude Opus 4.7. Models before it, Claude Opus 4.5 among them, fit about 750k words in 1M tokens. On the current tokenizer, 1M tokens holds roughly 555k words, or about 2.5M Unicode characters.

A fair correction would give both figures and name Claude Opus 4.7 as the dividing line. If the post mentions Claude Opus 4.5 specifically, add that its context window is 200K tokens, or roughly 150k words, so it never holds the full million.